**Connecting the MCP Inspector to a local Python server**

The MCP Inspector, the testing tool from the maintainers of MCP, connects to a local MCP server when you give it the command that starts that server. It then launches the server itself and talks to it over MCP, just as Claude Code does. For a Python server, the start command is `python` followed by the path to the server's file:

```bash
npx @modelcontextprotocol/inspector python path/to/server.py
```

Run this inside the virtual environment where the MCP Python SDK is installed.